Partway through an afternoon of scripting, a data analyst decides he wants to change how often his coding assistant stops to ask before acting. In Claude Code, that behavior is set by the permission mode, and Anthropic's August 7, 2026 article gives two ways to switch it. In the command-line interface (CLI), he presses Shift+Tab. In the desktop app, he uses the mode dropdown. One of the available modes is auto mode, which routes each tool call through a classifier in place of prompting him. Switching also matters when an action falls under a hard deny, a category such as data exfiltration that the classifier is designed never to approve. To run such an action, he has to switch out of auto mode or run the command himself.